Exact text matching keeps failing Daniel's chatbot on replies that are plainly right, merely because they are longer or phrased differently from his answer key. The end-to-end evaluation in the Claude Cookbook guide "Retrieval augmented generation" (July 2, 2024) avoids that problem by using a Claude model as judge and grading on substance. In the recorded run, Claude 3.5 Sonnet compared each Generated Answer (the system's reply) with a Correct Answer (the reference). It marked a reply correct when the key points were present, nothing critical was missing and nothing contradicted the reference. Different wording was accepted, and so was extra detail that did not conflict. One reply added that an evaluation suite can be re-run, which the reference omitted, and it still passed. Daniel can apply the same standard to his own test set.